**A `zoom` call and its `region`**

`zoom` lets Claude inspect part of the screen at full resolution in the `computer_toolset_20260801` computer use toolset. Its input, `region`, lists four numbers, `[x0, y0, x1, y1]`: the top-left corner followed by the bottom-right corner, in screenshot pixels. Your application captures that area and returns it as an image. Here the area runs from 100, 200 to 400, 350:

```json
{
  "type": "tool_use",
  "id": "toolu_01Kf7k2WpB4zQx6sC9dR3hTf",
  "name": "zoom",
  "toolset_name": "computer",
  "input": { "region": [100, 200, 400, 350] }
}
```